The `evaluation` object, which names the permission policy behind a tool call's outcome in Claude Managed Agents (beta), is absent when the agent names a tool that is not enabled in the session. In that case the server denies the call without evaluating any policy. The tool use event still reports the outcome by carrying `evaluated_permission: "deny"`, but it includes no `evaluation`.